**Is there an Anthropic talk on using loops in Claude Code that I can watch whenever I like?**

Yes. Anthropic's webinar "Startup Builds: Getting Started with Loops" is available on demand on claude.com, among the site's webinars. Its featured speaker is Mark Nowicki of Anthropic's Applied AI team, and its subject is loops in Claude Code. Although the description calls it a live session, the listing is marked "On demand." The webinar goes through the four loop patterns in Claude Code, shows how to build a working loop, and explains how to fix a loop that won't stop.